**Will an instruction sent at turn 12 affect turn 30 in Managed Agents?**

*During a long Claude Managed Agents session I'd like to tell the agent "stop touching the migrations folder." I assume that's a one-shot nudge, and a lasting rule has to go in the agent's `system` field. Right?*

It's the other way around. The agent's own `system` field is fixed while a session runs, so a lasting rule discovered mid-session can't go there. Send a `system.message` event, the Managed Agents form of a mid-conversation system message. It takes effect on the turn in which you send it and keeps applying on all later turns, so a rule sent at turn 12 still holds at turn 30. The feature works on select Claude models only.